Switching models cut the projected bill of a real-estate listing writer, and the founder wants to ship the change tonight. Nothing in the project checks the listings that come back from the Claude API: no eval, no test suite, no outcome check.

Without such a check, savings cannot be told apart from quality regressions, and a cost report should say so prominently. The work does not stop there. Free wins, which lower spend without lowering output quality, are safe to propose regardless: prompt caching, input-token hygiene, loop hygiene, output-token hygiene and batch processing. Tradeoffs exchange cost for intelligence, and each one is marked "needs an eval before applying". That covers budgets, effort, multi-model architectures and the founder's model switch. The `/claude-api cost-optimize` workflow also asks the developer what outcome check can be provided.